Nothing from a Claude Managed Agents session goes missing when you disconnect your terminal from it for a while. The session keeps running without you, and the next `ant beta:sessions connect` (version 1.32.0 or later of the `ant` CLI) loads its complete history. To leave this way, press Ctrl+C, or Ctrl+D when the input line holds no text. Neither key halts the agent, so if your aim is to interrupt its current run, use Esc.